**Can I just paste my API key into the workflow YAML for the Claude Code Base Action?**

No. The README of `anthropics/claude-code-base-action`, the GitHub Action that runs Claude Code in workflows, warns: "Never commit API keys directly to your repository! Always use GitHub Actions secrets." Writing the key as a literal value in the workflow file exposes it:

```yaml
# ❌ WRONG - Exposes your API key
anthropic_api_key: "sk-ant-..."
```

Store the key as a GitHub Actions secret instead, and have the `anthropic_api_key` input refer to that secret by name, so the committed file holds only the reference:

```yaml
# ✅ CORRECT - Uses GitHub secrets
anthropic_api_key: ${{ secrets.ANTHROPIC_API_KEY }}
```